Bus-depot mechanics read drivers' end-of-shift notes, and a Claude API classifier marks each note as "defect reported" or "no defect." Two prompts tie at 91% accuracy. The foreman finds that one misses brake complaints while the other sends mechanics to healthy buses.

Accuracy alone merges those two kinds of mistake into one number. When a classification-style eval contains both positive and negative cases, precision, recall and specificity are the preferred metrics. With "defect reported" as the positive class, precision is the share of flagged notes that really describe a defect. Recall is the share of real defects that were flagged. Specificity is the share of no-defect notes left unflagged.

The developer computes all three for each prompt. Missed brake complaints then appear as lower recall, and needless inspections appear as lower precision and specificity.